**Three roles compared: what changes in the product-legal plugin**

The cold-start-interview skill, the setup interview of the product-legal plugin in anthropics/claude-for-legal, asks who will use the plugin day to day. The answer feeds every skill's work-product header and the way outputs are framed.

| Role | Who it covers | Output framing |
|---|---|---|
| 1. Lawyer or legal professional | Attorney, paralegal, product-legal ops under attorney oversight | "ATTORNEY WORK PRODUCT" header |
| 2. Non-lawyer with attorney access | PM, founder, business lead or marketing ops with an in-house or outside attorney to consult | Research framing, with attorney-review checkpoints before a launch clears |
| 3. Non-lawyer without regular attorney access | A person handling it themselves | Same as role 2 |

Roles 2 and 3 lose no features. Launch review, feature risk assessment, marketing-claims review and triage all stay available. The skill has Claude explain this once, not on every output, along with the change in framing: results arrive as research for attorney review rather than verdicts, so "cleared to ship" becomes "here's what I found and here are the questions to ask before you ship."

Only role 3 receives guidance on finding a lawyer. The skill calls the professional regulator's referral service the fastest starting point: the state bar in the US, the SRA or Bar Standards Board in England & Wales, the Law Society in Scotland, Northern Ireland, Ireland, Canada or Australia, or the local equivalent. Many offer free or low-cost initial consultations, it notes. Small businesses are also pointed to local law school clinics and, in the US, SCORE mentors, while individuals are pointed to legal aid organizations, which cover many practice areas.